A real estate analytics app needs listing data for several neighborhoods, and none of the queries depends on another. The developer wonders whether Claude's script has to wait for each one in turn.

It doesn't. In programmatic tool calling on the Claude API, which requires the code execution tool at `code_execution_20260120` or later, Claude calls your tools from Python code in a container. A tool that allows a code execution caller, set with `"allowed_callers": ["code_execution_20260120"]`, appears to that code as an async Python function. Claude's code awaits it with top-level `await`, and it can run several calls in parallel with `asyncio.gather`. For a tool named `query_database`, the code Claude writes could look like this:

```python
north, south = await asyncio.gather(
    query_database({"sql": "<sql>"}),
    query_database({"sql": "<sql>"}),
)
```

The developer defines the tool and returns its results, and Claude writes the script.